An interactive-fiction studio gives its writers a settings screen with a sampling slider and a switch for deeper step-by-step reasoning. The developer needs to know what limits the slider should have while the switch is on.

The switch corresponds to extended thinking, and the slider to `top_p`, the nucleus sampling parameter in the Messages API. From May 22, 2025, requests with extended thinking enabled could set `top_p` to values between 0.95 and 1. The settings screen could therefore clamp the slider to that range whenever a writer turned thinking on. A value such as this one fell inside it:

```json
"top_p": 0.97
```

A value like 0.9 fell outside the range. On the same date the default `top_p` for all models changed from 0.999 to 0.99, which also sits between 0.95 and 1.